**Planning a model upgrade on Amazon Bedrock without losing fallback support**

A team runs three services on Amazon Bedrock, using Claude Opus 5.5, Claude Sonnet 5.5, and Claude Mythos 5. All three depend on client-side fallback, the SDK middleware (beta, Messages API) that retries refused requests on other models. The team wants to move to Claude Opus 5.6, Claude Sonnet 5.6, and a later Mythos version.

**Today.** Amazon Bedrock lists eight models for the feature: Claude Fable 5.1, Mythos 5.1, Fable 5, Mythos 5, Opus 5.5, Opus 5, Sonnet 5.5, and Haiku 5.5. The current setup is covered.

**The Opus and Sonnet upgrades.** Neither Opus 5.6 nor Sonnet 5.6 is on that list, and Fable 5.2 and Mythos 5.2 are absent as well. Amazon Bedrock (bedrock-runtime) lists all four among its eleven models. Claude Platform on AWS, with nine models, includes Opus 5.6 and Sonnet 5.6 too.

**The Mythos service.** Order matters here. Of the twelve models supported on the Claude API, Amazon Bedrock (bedrock-runtime) is missing exactly one, Claude Mythos 5, so moving this service unchanged would leave it on an unlisted model. Amazon Bedrock covers Mythos 5.1 and Mythos 5; bedrock-runtime covers Mythos 5.2 and Mythos 5.1. Claude Mythos 5.1 is the overlap. Claude Platform on AWS lists no Mythos model, and neither does Microsoft Foundry (hosted on Azure).

**The plan.**

1. Upgrade Mythos 5 to Mythos 5.1 while still on Amazon Bedrock.
2. Move all three services to Amazon Bedrock (bedrock-runtime). Opus 5.5 and Sonnet 5.5 belong to the six models that all three AWS options list, along with Fable 5.1, Fable 5, Opus 5, and Haiku 5.5.
3. Upgrade to Opus 5.6, Sonnet 5.6, and, if wanted, Mythos 5.2.